**Q: First command for Claude CMEK on Azure Key Vault?**

Begin with a check of the vault that will hold the customer-managed encryption key (CMEK). Run this in the Azure CLI or Cloud Shell before anything else:

```bash
az keyvault show --name <your-vault-name> \
  --query "{sku:properties.sku.name, rbac:properties.enableRbacAuthorization, purge:properties.enablePurgeProtection, pub:properties.publicNetworkAccess, net:properties.networkAcls.defaultAction, ipRules:properties.networkAcls.ipRules, uri:properties.vaultUri, tenantId:properties.tenantId}"
```

The output reports the SKU, RBAC authorization, purge protection, public network access, the network default action and the IP rules, which are the settings that must meet Claude's CMEK requirements. It also returns `uri`, the vault URI, and `tenantId`. Copy those two values, since whoever adds the key in Claude needs the vault URI, the key name, and the tenant ID.